# Worked example: reading a List Compliance Role Permissions response

Suppose a request to the Claude API's List Compliance Role Permissions endpoint, which lists what one role in an organization permits, comes back with status 200 and this body:

```json
{
  "data": [
    {
      "action": "claude_code",
      "resource_id": "a1b2c3d4-e5f6-4789-a012-3456789abcde",
      "resource_type": "organization"
    }
  ],
  "has_more": true,
  "next_page": "cGFnZV90b2tlbl9leGFtcGxlXzE3MzQ1Njc4OTA="
}
```

**What is permitted?** The `action` field names the action allowed on the resource. In this entry it is `claude_code`.

**On what kind of resource?** `resource_type` gives the type, here `organization`.

**On which resource exactly?** `resource_id` identifies it. This one is a UUID, `a1b2c3d4-e5f6-4789-a012-3456789abcde`. All three fields of a permission object are strings.

**Is this the role's complete list?** No. `has_more` is `true`, which means further records lie beyond this result set. The string in `next_page` is the token for retrieving them, and it goes into the `page` parameter of the next request. The field is typed as string or null, so code that reads it must handle both.

**How many permissions can one response hold?** That depends on the optional numeric `limit` query parameter, which sets the maximum number of results. Its default is 500, its minimum is 1 and its maximum is 1000. Adding `?limit=1` to the URL asks for at most one permission per response, while `?limit=1000` asks for the largest page the endpoint allows.